Renée, the finance lead at a language-learning company, noticed that April's Claude API spending came in higher than March's. She wants to know whether one model drove the rise and whether it happened gradually or on a few days.

The Cost page in the Claude Console, at platform.claude.com/cost, is built to explain spending across models. It shows costs for an individual model or for all models combined, gives a monthly breakdown for specific months, and includes a daily cost chart that visualizes spending over time. Renée selects April with all models combined and scans the daily chart for the expensive days. She then selects each model separately to see which one accounts for the increase, and repeats this for March. Her Billing role grants access, as do the Developer and Admin roles.